**I maintain a nightly job that uses a legacy Claude workspace key, and we're switching it to a service account key. I'm not an admin. Who do I go to for the key?**

Ask an organization admin to create the service account key. That type of Developer API key acts as a service account instead of a person, so it keeps working when one teammate leaves, and it stops when the service account is archived.

When you make the request, say which workspace the old key belongs to. The new key should be scoped to that workspace unless the job needs more than one. If no suitable service account exists yet, the admin creates one on the Service accounts page in the Claude Console and adds it to the workspace.